An app that hits its Claude API rate limit, or finds the API overloaded, has three common ways to respond: let Apple's `SystemLanguageModel` take that turn, hold the request in a queue, or put a retry control on screen. In Swift code using Claude for Foundation Models (beta; iOS, macOS, visionOS and watchOS 27), the signal to act on is `.rateLimited`, a case of `LanguageModelError`:

```swift
do {
  let response = try await session.respond(to: prompt)
  print(response.content)
} catch let error as LanguageModelError {
  // On .rateLimited: fall back, queue, or offer a retry.
}
```